Because it closes an investigation, a spurious correlation delivered with confidence is judged worse than having no correlation at all. That judgment is why skills in Anthropic's Claude for Manufacturing plugin are told to decline to correlate data from different systems when the time alignment between those systems cannot be established. Both the reasoning and the rule are set out in `absent-is-not-zero.md`, a guidance file shared across the plugin.